**Q: My MCP client uses a metadata URL as its client ID, and authorization ends in invalid_client. What is the server checking?**

SEP-991, the Model Context Protocol (MCP) proposal created 2025-07-07, describes four checks that the authorization server makes after fetching a Client ID Metadata Document, the JSON file at your client ID URL:

1. The `client_id` matches the URL.
2. The `redirect_uri` is in the allowed list.
3. The document structure is valid.
4. The domain is allowed by the trust policy.

When validation fails, the server returns an error response with `error=invalid_client` or `invalid_request`. Go through all four, and note that the last depends on the server's policy, so a well-formed document can still be refused. SEP-991 is historical; the current MCP specification is authoritative.